# Planning arithmetic: absorbing an acquired company's networks

Before writing any automation, a network team can estimate an IP allowlist import on paper. The Claude Admin API's allowlist endpoints (beta, `anthropic-beta: admin-ip-allowlist-2026-10-22`) replace the whole list on each write, and four limits shape the plan.

Suppose the list holds 380 ranges. The acquired company brings 620 ranges, and 90 of the existing ranges will later be replaced by new ones.

**Size.** 380 plus 620 is exactly 1,000, the maximum. One more entry returns 400 `ip_allowlist_too_many_ranges`.

**Breadth.** Each imported range must be `/8` or narrower for IPv4 and `/32` or narrower for IPv6. An IPv6 `/31` fails with 400 `ip_allowlist_range_too_broad`, and the range named in `ip_range` has to be split, which uses extra entries. Ranges or lists already beyond these limits are allowed to remain.

**Changes per request.** Every addition and every removal counts as one change, and a request can carry 450. Sending all 620 at once returns 400 `ip_allowlist_too_many_changes`, so the import takes two writes (450, then 170), the second built from the first response. Each saved list takes effect, so the sender's address stays in both.

**Room for the swap.** Replacements are added before the ranges they replace are removed, and a full list has no space for old and new together. The team first deletes ranges that nothing uses, or merges several into one broader range, until 90 slots are open.

**Request rate.** Each organization has 60 writes and 300 reads per minute, tracked separately from other Admin API endpoints. A handful of writes fits easily, but a write that changes nothing still counts. Exceeding a limit returns 429, and the `retry-after` header gives the wait.